**Q: I set `API_TIMEOUT_MS` to "120000" in my TypeScript Agent SDK app, but a response streamed for well over two minutes and nothing cut it off. Isn't that the total time limit for a request?**

No, it covers only the wait for response headers. `API_TIMEOUT_MS` is the number of milliseconds that each API request attempt can wait before the headers arrive. Once they have arrived, the variable places no limit on how long the streaming response runs, so your long stream behaved as designed. The default is `600000`, and the value applies to the main loop and to all subagents.

```typescript
options: { env: { ...process.env, API_TIMEOUT_MS: "120000" } }
```

A response body that stops streaming after the headers is handled by a separate mechanism, Claude Code's stream watchdog, whose idle time is set with `CLAUDE_STREAM_IDLE_TIMEOUT_MS`.